Stopping a polling loop after a fixed amount of total time takes explicit code when Claude Managed Agents events are read over raw HTTP in Python. The library settings will not do it: `timeout=(c, r)` in `requests` and `httpx.Timeout(n)` reset on every byte. The loop has to watch the clock itself with `time.monotonic()` and exit once the limit passes.

```python
import time

start = time.monotonic()
while time.monotonic() - start < 120:
    ...  # request GET /v1/sessions/{id}/events
```